A developer advocate is preparing a talk on how much prompting it takes to get a working Claude Code extension, and he wants a real case with the actual wording.

Replay Theater, in anthropics/claude-code-playground, is such a case. It started as one of ten mod ideas that Claude wrote, pitched as "Scrub through what Claude just did". The idea described a timeline of every edit, using `ui.render` on `Pane` with `Button` elements and recording each edit from `tool.call`, so a developer could review a long run in a minute. It called the mod "A bigger project," because the timeline needs its own state.

One short build prompt then picked this idea and two others by number:

```text
implement 1,2,7. give me zips for them. test them in claude code and get me screenshots of what they look like when used.
```